**Q: I've been asked to put together a group to oversee our AI rollout. Who needs a seat at the table?**

Anthropic's Enterprise AI Transformation Guide calls this group the AI steering committee and says successful change management begins with assembling it. The committee should represent critical business functions and decision-making authority. Five kinds of members are recommended:

- The CEO or another C-suite sponsor who can remove organizational obstacles.
- Functional leaders who understand operational realities.
- Technology executives who grasp implementation requirements.
- Finance representatives who track ROI (return on investment) and manage budgets.
- Legal or compliance leaders who can establish governance frameworks.